**Ruby: which fields does Claude need from an MCP tool, and how do I tell text from tool requests in the reply?**

Three fields are needed in the mapping used by the Ruby client from the Model Context Protocol (MCP) "Build an MCP client" tutorial (docs version 2026-07-28): `name`, `description` and `input_schema`. Together they form the Anthropic tool format.

```ruby
available_tools = @mcp_client.tools.map do |tool|
  { name: tool.name, description: tool.description, input_schema: tool.input_schema }
end
```

For the reply, pattern-match each content block against classes from the Anthropic Ruby SDK. `Anthropic::Models::TextBlock` holds Claude's text, and `Anthropic::Models::ToolUseBlock` is a request to run a tool.

```ruby
response.content.each do |block|
  case block
  when Anthropic::Models::TextBlock
    final_text << block.text
  when Anthropic::Models::ToolUseBlock
    tool_uses << block
  end
end
```